**Check for updates** and **Sync automatically** are the two controls for refreshing a Cowork marketplace that is backed by a Git repository of plugin packages. Selecting **Check for updates** on the marketplace pulls the latest plugins from its repository. **Sync automatically** is a setting that you turn on as the alternative to running that check yourself.